**Which FactSet tools in Claude have names pointing to prices, fundamentals, estimates or macro data?**

FactSet AI-Ready Data, a Claude marketplace listing that connects FactSet's financial data and analytics to Claude, includes six tools whose names fit or sit close to those topics. Two names mention prices: FactSet_GlobalPrices and FactSet_BondPrices. The other four are FactSet_Fundamentals, FactSet_EstimatesConsensus, FactSet_Metrics and FactSet_Macroeconomics. These six belong to a set of 24 tools named on the listing. The listing's description says that it brings FactSet global prices, fundamental analysis, earnings estimates and research insights into Claude.